**I'd love to show the advisor's suggestions in my UI. Can't I just set the advisor to `claude-opus-4-8` on my Claude Sonnet 5.6 agent in Managed Agents?**

That pairing is invalid. `claude-opus-4-8` is a plaintext advisor, one whose advice your client can read, but in Claude Managed Agents (beta) it is allowed only when the agent's own model is `claude-opus-4-8` or below.

Agents on the following models can pair only with redacted advisors, whose advice the agent reads server-side while the client sees `[{"type": "redacted"}]`:

- Claude Opus 5 and later
- Claude Sonnet 5.5 and later
- Claude Fable 5.2 and Claude Mythos 5.2
- Claude Fable 5.1 and Claude Mythos 5.1

Claude Sonnet 5.6 falls in the second group, so client-readable advice is not available for your agent.